Timetable drafts, crew notes, and passenger announcements each have their own environment in a ferry operator's self-hosted Claude Managed Agents deployment. Following a database restore, an engineer checked the worker credentials once, saw nothing odd, and nearly moved on.

One run covers the environment passed in `-env`, so `cma-server-admin list-keys` has to be repeated for all three. `ant beta:environments list` returns the IDs. From the old archive's top directory, the engineer runs this command with each ID in turn:

```bash
echo "$ANTHROPIC_API_KEY" | ./cma-server-admin list-keys \
  -base-url http://127.0.0.1:8400 -env env_01595EKxaaTTGwwY3kyXdtbs \
  -key-file - -all
```

The check matters because a restore resets environment keys, the credentials that workers authenticate with, to their state in the backup. Keys revoked later work again, and keys created later have disappeared.